Requests that the Anthropic SDK or the `ant` CLI send to Claude on Amazon Bedrock's `bedrock-runtime` endpoint all arrive at one API, and that API ignores headers when it determines which betas to enable. A beta is therefore switched on from inside the body of the request. The API is InvokeModel, and the place it checks is the body's `anthropic_beta` array, which holds the beta names as its elements.